**Briefing: support for Claude Startups members beyond credits**

*Subject.* Claude Startups, Anthropic's program for founders building companies on Claude, includes three kinds of support that are separate from its credits and discounts. Anthropic described them in its expansion announcement of October 6, 2026.

*Background.* Anthropic says it created the program because fast building makes differentiation harder: if anyone can build quickly, founders have more trouble telling what will set their product apart, especially while the underlying models keep improving. Startup costs and the work of finding and setting up the right tools add to the load. Anthropic's position is that time with the people who build the models helps founders see where models are heading, choose where to differentiate, and handle these challenges early.

*Access to Anthropic.* Members can book office hours with Anthropic's Applied AI team. The sessions are virtual.

*Reaching Claude users.* Claude Marketplace is the place where people using Claude find connectors and plugins. An approved listing therefore puts a product in front of those users across Claude's apps. Members receive hands-on help with building their listing and submitting it for review; the reach that Anthropic describes comes with approval.

*Community.* Membership gives access to events like Founder House, hackathons and meetups, with the caveat that space is limited. It also gives access to the Startup Newsletter, which carries product and ecosystem news and gives members a chance to be featured.

*Status.* According to Anthropic's update of October 13, 2026, the current cohort was full and applications were not being accepted at that time.